**Require two approving reviews for Claude Tag pull requests**

Requiring two approving reviews is GitHub's built-in setting, and one way to get a second person onto pull requests that Claude Tag opens. Because Claude is the author, the requester's approval would satisfy a one-review rule by itself. Set the two-review requirement in a branch protection rule or ruleset on each branch Claude opens pull requests against. It isn't limited to Claude: pull requests from people need two approvals as well. Pair it with dismissing stale approvals when new commits are pushed.